Inside a radio station's playlist-blurb tool sits this logic: catch every exception, convert it to text, and retry if the text contains "limit" or "overload". Dropped connections to the Claude API slip past the word search, and nobody can tell from the logs what failed.

The Anthropic SDKs define a distinct exception class per HTTP status, and code should rely on those classes, never on matching message strings. A single broad catch-all discards the information they carry. Clauses run from most specific to the base class, separating retryable errors (429, status 500 and above, network) from non-retryable 4xx errors:

```python
try:
    msg = client.messages.create(...)
except anthropic.RateLimitError as e:        # 429, retryable
    ...
except anthropic.InternalServerError as e:   # >=500, retryable
    ...
except anthropic.APIStatusError as e:        # remaining 4xx, not retryable
    print(e.status_code, e.message)
except anthropic.APIConnectionError as e:    # network, retryable
    ...
```

A 429 caused by a monthly spend cap is not retryable.